Software teams that want Claude's help with debugging, technical documentation, code review, standups, architecture decisions or incident response can get it from a single Anthropic plugin. The primary target for that plugin is Cowork, the agentic desktop application made by Anthropic, although Claude Code users can run it too. It is called the engineering plugin, and it lives in the GitHub repository `anthropics/knowledge-work-plugins`.